`claude-mythos-5-1` selects Claude Mythos 5.1, which is offered only to verified organizations and is not offered on Claude Platform on AWS. It equals Claude Fable 5.1 in capabilities, limits, per-token pricing and API behavior, with one exception: on the Claude API, Vertex and Foundry, the API enforces its history-editing check (the check on edited earlier turns) by default. New work should use `claude-mythos-5-2` where the organization has access and `claude-fable-5-2` where it does not.